**Keeping the right input report after a mid-stream fallback**

When a server-side model fallback happens partway through a streamed beta Messages API response, the report of input changes you should keep is the one for the model that actually served the answer. A streaming client gets it by overwriting: store the array delivered with `message_start`, then replace it whenever a `message_delta` repeats it, so that the final copy wins. The array in question is `input_transformations`, and it requires the `thinking-binding-controls-2026-08-01` beta header.